**Suggesting a Claude Code plugin from a Python tool**

A Python command-line tool can lead Claude Code to show an install prompt for its plugin, provided the plugin is in an official marketplace such as `claude-plugins-official`. The tool checks its environment for `CLAUDECODE` and sends a single line to standard error:

```python
import os, sys

if os.environ.get("CLAUDECODE"):
    print(
        '<claude-code-hint v="1" type="plugin" value="example-cli@claude-plugins-official" />',
        file=sys.stderr,
    )
```

The plugin's own marketplace name goes where `example-cli` stands. The printed line is called the `<claude-code-hint />` tag.